**Who bills an agency for Claude on a cloud platform**

A government agency that uses Claude as a managed cloud service is billed by its cloud provider, and according to Anthropic it typically pays per token at that provider's standard pricing. Questions about prices and any commitment requirements go to the agency's account team at AWS or Google Cloud. The two services through which Claude is offered this way are Amazon Bedrock and Google Cloud Vertex AI.